**The tenant-level admin isn't in the role list**

Hamid manages one agency's organization in Claude for Government. His central IT group asked him to make their new hire an administrator over the whole tenant, but the role choices on the **Users** page show only User, Owner and Primary Owner.

Tenant administrator access is not an organization role. It is a separate membership at the tenant level, managed on the **Admins** page, so that is where the new hire has to be added. Once someone is a tenant administrator, they can grant or remove the Primary Owner role in an organization and change a Primary Owner's seat tier. There is one exception: if the organization manages its own billing account, a tenant administrator cannot make those Primary Owner changes.